A platform engineer routes Claude Desktop traffic through a company gateway that exposes models under internal aliases. On the **Desktop usage** page for this third-party (Desktop 3P) deployment, conversations using those aliases have no cost estimate.

Claude Desktop works out the estimated US dollar cost for each conversation and model on the device. It uses either Anthropic list prices or the rates an administrator sets under **Models** on the **Connection** page, and labels the estimate `list` or `managed` to show which applied; a report might carry `0.0133` with `list`. A model ID that the app can't match to a Claude model, such as a gateway alias, gets no estimate. The fix is to set a rate under **Models** for that exact ID.